`/product-legal:customize`, a skill in Anthropic's claude-for-legal repository, tells Claude to begin by reading two files, the plugin config and the shared company profile one level up:

```
~/.claude/plugins/config/claude-for-legal/product-legal/CLAUDE.md
~/.claude/plugins/config/claude-for-legal/company-profile.md
```

If the plugin config does not exist, or if it still contains `[PLACEHOLDER]` values, Claude is to tell the user that setup has not been run and to run `/product-legal:cold-start-interview` first. The reason given is that customize is for adjusting a profile the user already has.